A network engineer at a shipping company keeps `api.anthropic.com` blocked at the firewall, and her workaround for updating Claude Desktop has been to lift the block for an hour each month. She would like the app to find new versions without that routine.

The managed-configuration key `updateViaUpdatesHost`, shown in the app as "Check for updates on releases.claude.com", fits her case. Set to `true`, it makes Claude Desktop read its update feed from `releases.claude.com`, so `api.anthropic.com` can stay blocked. It is a boolean, defaults to `false`, and has been available since version 1.26832.0. She can set it in an MDM (device management) profile or the local configuration file, or return it from a bootstrap server.

One more host matters. The key moves only the feed, and the installer still downloads from `downloads.claude.ai`, so she must keep that host open too.